**Question:** Besides the status, what does the Claude user profile lookup say about a customer's connection history? I'd like a timestamp for when they left, plus the connections themselves.

**Answer:** For a Claude Platform OAuth app (beta), the `GET /v1/user_profiles/{id}` response covers both. When `connection_status.type` is `disconnected`, meaning the profile was linked and its connections have ended, `last_revoked_at` tells you when the last connection ended.

The list is `oauth_connections.data`, which you get for any status. It holds the profile's connections to your app, up to 100 of them. Look at `truncated` before treating it as complete: that field is set when the list might be missing connections.